**Q: How do I tell if a Bedrock memory version was redacted? Just test whether `content` is null?**

Check `redacted_at` instead. On Amazon Bedrock, the beta Claude API represents each entry in a memory's history as a `BetaManagedAgentsBedrockMemoryVersion` object, and `redacted_at` is the field meant for finding out whether that version was redacted. A redacted version does have `content` set to `null`, along with `path`, `content_size_bytes`, and `content_sha256`, but a null `content` is not the indicator to rely on. Anthropic's own sample object shows `"content": null` together with `"redacted_at": null`, while `path` and `content_size_bytes` still hold values. Retrieval of a redacted version also succeeds, so a successful response does not tell you that the version is unredacted.